A user asks a question that needs a database query, and the Claude API request has both thinking and tools set up. Claude reads the tool definitions and the user's message. It then reasons in a thinking block, writes a text response, and issues a tool use request for the query tool. Those two inputs and three outputs make up the first turn of a conversation that combines thinking with tool use.